**Questions and Answers: Automation With the RSVPify Connector for Claude**

*Who is behind the connector?*

The connector links Claude to RSVPify, an event operations platform headquartered in Chicago, Illinois, whose website is rsvpify.com. RSVPify says it is trusted by over half of the Fortune 500, and it describes itself as equipped with enterprise-grade security, robust branding controls and bidirectional integrations.

*How does the connector relate to Cue?*

Cue is RSVPify's in-app assistant. RSVPify's listing in the Claude marketplace says that every action Cue can take is available through the connector, "so Claude can drive your event program end-to-end."

*Can it take over repetitive manual work?*

Automating manual actions is one of the uses the listing gives. Its example prompt is: "For every new registrant, tag them by company from their email domain, tag anyone whose title contains CEO, CFO, or Founder as C-Suite, tag dietary restrictions from the intake question, and flag anyone from our top 20 accounts as VIP."

*What information do those rules rely on?*

Each of the four rules draws on something different. The company tag comes from the registrant's email domain. The C-Suite tag comes from the job title, which must contain CEO, CFO or Founder. Dietary tags come from the intake question, and the VIP flag depends on whether the person is from one of the organizer's top 20 accounts.